Pods from a setup run that failed can outlast the Helm install of a Claude Enterprise MCP tunnel that you just removed. You would spot them in `kubectl -n mcp-tunnel get pods,secrets`, a list that ought to contain nothing from that install. Renewal pods staying on Argo CD are the one allowed exception. To clear the failed Job along with its objects, select them by the name `mcp-tunnel-setup` (for an install called `mcp-tunnel`):

```bash
kubectl delete job,sa,role,rolebinding,netpol -n mcp-tunnel \
  --field-selector metadata.name=mcp-tunnel-setup
```